**Q: A colleague says the Zoom Electron Meeting SDK sample can have build trouble on recent Python and that we should lock down our toolchain. Is she right?**

She is, according to the Electron Meeting SDK troubleshooting notes in the Zoom plugin for Claude, part of the anthropics/knowledge-work-plugins repository. Those notes say that the sample package notes mention build issues with newer Python versions, related to distutils, and that the sample notes suggest using older Python versions. The plugin adds its own advice: pin the versions of your build environment in CI (continuous integration, the automated build pipeline) and document the exact toolchain used for your release branch.